# Code review: sending background context with the Claude Agent SDK for TypeScript

**Change under review:** a support tool pushes a ticket's history into a session as an `SDKUserMessage` before the human asks anything. It generates a `session_id` for every message, discards the assistant reply that the history provokes, and renames the session afterwards.

**Comment 1: avoid the throwaway reply.** The history does not need an answer. Version 0.2.110 of the TypeScript SDK added an optional `shouldQuery` field to `SDKUserMessage`, and `false` appends the message without starting an assistant turn. With `historyMessage` standing for the message you already build:

```ts
const silent = { ...historyMessage, shouldQuery: false };
```

The same release fixed a bug in which `shouldQuery: false` messages set off auto-title generation, prompt suggestions and `UserPromptSubmit` hooks, so none of those should be expected from this message.

**Comment 2: drop the ID generator.** `session_id` has been optional on `SDKUserMessage` since 0.2.86, and the SDK assigns one automatically when the caller leaves it out.

**Comment 3: set the title up front.** The ticket subject is known at the start, so pass it as the `title` option of `query()`, added in 0.2.113. That sets the session title and skips auto-generation. Relying on automatic titles is fragile here in any case, because from 0.2.110 their generation respects `CLAUDE_CODE_DISABLE_NONESSENTIAL_TRAFFIC` and `CLAUDE_CODE_DISABLE_TERMINAL_TITLE`.

**Comment 4: measure the cost.** Long ticket histories occupy the context window. The `getContextUsage()` control method, which also arrived in 0.2.86, returns a breakdown of context window usage by category and is the way to check.